Every time the program manager at a youth mentoring group starts a new draft with Claude, he explains the same background again: which folder holds what, and the tone his organization uses. He wants to stop repeating himself, and he isn't sure what Claude retains.

Anthropic's on-demand webinar "Claude for Nonprofits: A Staff Guide to Making Claude Useful on Day One" takes up both questions. It teaches nonprofit staff how to tell Claude once where their things live and how their organization writes. The purpose is that the next draft starts from the staff member's own context instead of a blank page. The session also explains what memory does and doesn't keep, which answers his second question. He can watch the 45-minute recording, which covers the Team and Enterprise plans with each one labeled.